Update a Credential, the beta endpoint that edits a credential in a vault, has sample curl requests for three platforms: the Claude API, Claude Platform on AWS and Google Cloud (Anthropic managed). All three send an identical JSON body and the three headers shown here. They differ only in the URL, the way they authenticate and the way the workspace is specified.

```bash
-H 'Content-Type: application/json' \
-H 'anthropic-version: 2026-10-21' \
-H 'anthropic-beta: managed-agents-2026-04-01'
```